**Q: I'm new to Anthropic's clinical-trial-protocol skill, and my study drug is a subcutaneous injection. Will the administration instructions just be generic text that's the same for every drug?**

No, they depend on the route. The Step 3 intervention subskill of the clinical-trial-protocol skill (anthropics/healthcare repository) asks Claude for route-specific instructions. For a subcutaneous (SC) drug like yours, that means injection technique, rotation of injection sites and needle specifications. An intravenous (IV) drug gets infusion preparation, infusion rate and duration, infusion pump requirements and line flushing. An oral (PO) drug gets timing relative to meals and swallowing instructions, such as with water and do not crush. The subskill also asks for the dosing days within the cycle, with the example "Days 1, 8, and 15 of each 21-day cycle".